**Q: Who is Classmethod, and why does the name come up in connection with Claude Code?**

Classmethod is a Japanese cloud integrator, and Anthropic published a customer story about its use of Claude Code, a command-line tool for agentic coding. The company adopted Claude Code for AI-driven development as a way for its engineering teams to overcome chronic labor shortages, in a Japanese technology sector where demand for skilled engineers keeps growing. The headline result in Anthropic's story is productivity gains of up to 10x. That number is an upper bound, stated as "up to," so it describes the best gains Classmethod reached and is not presented as an average across all of its work.